A museum educator has written a few small MicroPython programs and wants to know where each file lands on an M5Stack board. In the m5-onboard skill from Anthropic's cwc-makers plugin, `install_apps.py` uploads every `.py` file from a source directory through the MicroPython REPL in paste mode. Root-level `*.py` files go to `/flash/`, and `apps/*.py` files go to `/flash/apps/`, the folder that UIFlow's stock launcher scans. The script then reboots the board with `repl_reset`. If the bundle has a root `main.py`, the script also sets the NVS key `boot_option=2`, so UIFlow's own launcher does not run and that `main.py` takes over the boot flow.

```
python3 scripts/install_apps.py --port <PORT> --src buddy
```

`--src` also accepts a path to any directory of `.py` files, such as the educator's own.